"Tool use with the Messages API" is a course on Claude Academy, the learning site at academy.claude.com. Its lessons fall into five groups: "Reliable calls", "Parallel and streamed tool calls", "Tools Anthropic provides", "Costs of tool-heavy requests" and "Quiz and next steps". The first four groups hold the subject lessons, and the last one closes the course with a quiz and next steps.